A developer who reads the Compliance API feed (`GET /v1/compliance/activities`) and looks for before-and-after values on a change to a user's Claude Code plugin marketplace selections will find those value fields unfilled. The two fields that appear to serve that purpose were withdrawn, and the API never fills them in. They are `previous_value` and `new_value` on the `claude_code_user_marketplaces_updated` activity, so code that parses this activity type should not depend on either one.